Ngozi, a staff engineer, is planning to write her own check that runs whenever Claude Code finishes a turn, asks a model whether the work is done, and sends Claude back to work if it isn't. She needs it for one afternoon's refactor only.

Claude Code already offers this as the `/goal` command. It is a wrapper around a session-scoped, prompt-based Stop hook, meaning a hook that fires after every turn and uses a model-evaluated prompt. Each time Claude finishes a turn, Claude Code sends the condition and the conversation so far to her configured small fast model. That model returns one of three verdicts, each with a short reason: not yet met, met, or impossible.

Ngozi types `/goal` followed by her condition, and it's active for the current session only. A Stop hook in her settings file would apply to every session in its scope.